Lawyers in private practice, whether solo or at a small or large firm, handle many clients and matters, and what is known about one must not leak into another. Anthropic's claude-for-legal repository addresses this in its IP Counsel Plugin (ip-legal) by giving each client or engagement its own separate workspace, which also tells a substantive skill which matter it is operating in. The skill that manages these workspaces is named matter-workspace, and it describes itself as "the thin file-management layer" behind the separation.